**I've had the Claude for Government Usage page open for an hour and the numbers haven't moved. One window also says "Starts when a message is sent." What am I looking at?**

The numbers are stale because the **Usage** page doesn't update by itself while it stays open. Select the refresh icon beside **Last updated** to load the current figures.

The text under each window's label tells you that window's state. "Resets …" means the window is currently running. "Starts when a message is sent" means no window is running at the moment. That text can be out of date too, so refresh before relying on what you see for the 5-hour or 7-day window.